**Q: In the Zoom plugin's Windows Video SDK rendering example (anthropics/knowledge-work-plugins), every video tile is stuck at 320x240, right?**

No. The 320x240 size is only the starting value. `VideoCanvasManager::CreateVideoWindow()`, the method that makes each render target, calls `CreateWindowExW` with those dimensions, and the manager's `UpdateLayout()` method sets the real size afterward. The window uses the `L"STATIC"` window class, sits under the manager's parent window, and carries the styles `WS_CHILD | WS_VISIBLE | WS_BORDER`.

```cpp
HWND hwnd = CreateWindowExW(
    0,
    L"STATIC",  // Simple static window class
    L"",
    WS_CHILD | WS_VISIBLE | WS_BORDER,
    0, 0, 320, 240,  // Size will be set by UpdateLayout()
    m_parentWindow,
    nullptr,
    GetModuleHandle(nullptr),
    nullptr
);
```